A median of 2.3 seconds to the complete response was the shortest wait among all settings that met the 95% accuracy bar for a chat agent in the Claude latency optimization cookbook (November 2, 2026). That setting answered 96.9% of tasks correctly and cost roughly $0.056 each. It combined Opus 5.5 at low effort with fast mode and both loop changes under test, prefetch and bigger pages, and the cookbook chose it for the chat product. The figures come from one eval on the Claude API, and changing service conditions mean they may not replicate between runs.